**Fetching the next or previous page of Claude for Government audit events**

Each response from the Claude for Government Compliance API includes two opaque cursors, `first_id` and `last_id`. To carry on past the page just read, send its `last_id` back in the `after_id` query parameter. To move the opposite way, send its `first_id` as `before_id`. Choose one direction per request, because `before_id` is not allowed together with `after_id`.

```http
GET https://<claude-for-government-host>/gateway-api/v1/compliance/activities?before_id=<first_id>
x-api-key: <your-compliance-api-key>
```